**I'm just getting started and planned to use Sonnet or Haiku. Someone said background tool calls in Managed Agents require Opus or Fable. True?**

That's mistaken. The feature is called async tools in Claude Managed Agents, and it lets an agent keep working and answer your messages while its tool calls run. Three Sonnet models and one Haiku model are listed for it:

- Claude Sonnet 5.6
- Claude Sonnet 5.5
- Claude Sonnet 5
- Claude Haiku 5.5

All four are available on the Claude API, Claude Models on Google Cloud (Anthropic managed), and Claude Platform on AWS. Claude Haiku 5.5 is the only Haiku version listed. The feature is in beta and requires the beta header `managed-agents-2026-04-01`. If your agent's tool calls are all short, a session without async tools is simpler.